**Hi! Can I make a Managed Agents agent in Python that has only my tool, with no shell or file access? Which fields do I need?**

Yes. In Claude Managed Agents (beta, header `managed-agents-2026-04-01`), put a single entry in the agent's `tools` list and leave out the built-in toolset, `agent_toolset_20260401`. The entry has `"type": "custom"`, a `name`, a `description` and an `input_schema` that describes the inputs:

```python
agent = client.beta.agents.create(
    name="Weather Agent",
    model="claude-opus-5-6",
    tools=[
        {
            "type": "custom",
            "name": "get_weather",
            "description": "Get current weather for a location",
            "input_schema": {
                "type": "object",
                "properties": {
                    "location": {"type": "string", "description": "City name"},
                },
                "required": ["location"],
            },
        },
    ],
)
```

This agent has `get_weather` and no built-in tools. Your code runs the lookup when the agent requests it. For real use, lengthen the description to three or four sentences.